Anthropic's guide "Building Effective AI Agents" lists several topics that it covers. These include architecture patterns from single agents to multi-agent orchestration, and technical requirements such as API capabilities, tool integration and memory management. It also addresses security and compliance frameworks, implementation strategies for building teams and infrastructure that scale with model improvements, and future-readiness indicators for systems that grow more powerful as the underlying models improve without growing more complex.